An associate is researching a software firm that bought a rival last year and still depends heavily on its founder. She wants a checklist of dangers tied to the firm itself and to its market, so that she misses none.

Task 1 (Company Research) of the initiating-coverage skill, in the equity-research plugin of Anthropic's financial-services GitHub repository, lists both kinds in Step 6 (Risk Assessment).

The company-specific risks are execution risk ("can management deliver?"), customer concentration, key person dependency, product or technology obsolescence, geographic concentration, and integration risk if there has been recent M&A (mergers and acquisitions). The industry/market risks are competitive intensity, regulatory changes, technology disruption, and market saturation.

Her firm's founder falls under key person dependency, and the purchase makes integration risk applicable. The step lists 4-6 company-specific risks and 3-4 industry/market risks as its counts.